The founder of a small software company does her own cold outreach. She already keeps Claude open for most of her working day, and she would like to handle her Reply.io campaigns there too instead of switching to another tab.

Reply.io MCP for Claude, also called Reply MCP, is the plugin for this. It is listed in the Claude marketplace, and it connects a Reply.io account to Claude so that outreach can be run without opening the Reply.io dashboard. The listing names four kinds of work: building sequences, managing contacts, approving drafts from Jason AI SDR, and tracking performance. To get started, she opens the plugin's marketplace page, selects Add to Claude, and signs in with her Reply account. From then on she can ask Claude to handle those tasks in her account.